The `create` method on `client.messages.batches` in the Anthropic Python SDK submits a batch to the Claude API's Message Batches API for asynchronous processing. Its `requests` list holds items that each pair a `custom_id` with Messages API `params`. The object it returns exposes `id` and `processing_status`.

```python
import anthropic
from anthropic.types.message_create_params import MessageCreateParamsNonStreaming
from anthropic.types.messages.batch_create_params import Request

client = anthropic.Anthropic()

message_batch = client.messages.batches.create(
    requests=[
        Request(
            custom_id="request-1",
            params=MessageCreateParamsNonStreaming(
                model="claude-opus-5-6",
                max_tokens=16000,
                messages=[{"role": "user", "content": "Summarize climate change impacts"}]
            )
        ),
    ]
)

print(f"Batch ID: {message_batch.id}")
print(f"Status: {message_batch.processing_status}")
```